**`/terminal-setup` in Zed printed a block of keybinding text and my `keymap.json` didn't change. What happened?**

Claude Code does that in three situations: it can't read or parse Zed's `keymap.json`, it can't back the file up, or it can't verify the result of merging in the Shift+Enter binding. In each case the file stays unchanged, and the printed block is the keybinding for you to add yourself.

A symlink is a further case to know about. If your Zed keymap is a symlink, you have to add the keybinding yourself. Until the binding is in place, Ctrl+J or `\` followed by Enter inserts a newline in Claude Code with no setup.